Released on April 24, 2026, the Rate Limits API gave administrators on Claude Platform a way to look up configured rate limits programmatically. Its queries cover two scopes: the limits set for the organization, and the limits set for that organization's workspaces. It was announced as a tool for administrators and described as a means of querying limits.